**Finding the routes of the ACME Tickets API**

The `/pacing` read and the overview's list of upcoming shows are served from `api/merchant.py` in the entertainment demo of anthropics/commerce-agents. A developer looking instead for the holds, waitlist, wallet, transfer or demo-return routes, or for the point where ticketing engine notices are passed to the agent as app events, will find them in `api/main.py`.